With a tool that a developer implements, the application runs the work and returns a `tool_result` to the Claude API. One way to involve a second model skips that step: it runs on the server side, and the client never sends a result back. This is the advisor tool, currently in beta, declared in the Go SDK with `anthropic.BetaAdvisorTool20260301Param`.